**show_content in the Claude Academy connector: what does it do?**

`show_content` displays a single item from Claude Academy, Anthropic's free learning site for Claude. Where the app supports it, `show_content` presents that item as an interactive card, which is a view you can read in place, images included. The card form depends on the app: apps that don't support cards get the item's text and link instead. Like the connector's other three tools (`search_academy`, `get_content`, and `list_content`), `show_content` is read-only, and it handles one item at a time.